`SKILL.md`, the main file of an Agent Skill for Claude, comes with three size limits. Two are validation rules for its YAML frontmatter, the metadata block: `name` allows at most 64 characters, and `description` allows at most 1,024 characters. The third applies to the body, the instructions themselves, and it is a recommendation: stay under 500 lines for optimal performance. The units differ, since the two frontmatter fields are counted in characters while the body is counted in lines.